**Where did the small review comments go?**

Aisha leads a mobile team whose review bot used to mention naming quibbles and old problems alongside real bugs. After an update its reports became shorter, and a junior developer who learned from the small remarks missed them.

The bot runs the `/code-review` command through the Claude Agent SDK for TypeScript. Version 0.3.352 changed `/code-review`, on Opus 5.5 and Fable below max effort, to look for missed bugs and hide minor findings. The change is tied to those two models and to effort levels under max.

The hidden findings can be shown with `--include-nits` or `--include-pre-existing`:

```
/code-review --include-nits
/code-review --include-pre-existing
```

Aisha keeps the shorter default for busy release weeks and adds a flag to the reviews that go to the junior developer.